Detecting usability issues in a customer's application and then fixing them is the job of Novus, a system that runs on Claude Managed Agents. The company behind it sells product analytics and AI tools, and its customers use them to understand how users behave and to act on that understanding so that product adoption grows. That company is Pendo, a North American software business listed as medium-sized in Anthropic's customer Q&A.